The batch tool, the text edit tool, the web search tool and tools for structured data each have a lesson in Claude Academy's course "Claude with Google Cloud's Vertex AI". Before reaching them, a learner works through tool functions, tool schemas, handling message blocks, sending tool results, multi-turn conversations with tools and using multiple tools. The module that holds this sequence is called "Tool use with Claude", the fourth in the course.